Setting up a PHP project for the Claude API takes one Composer command that names two packages. One is version 7 of Guzzle, the HTTP client that Anthropic recommends for this library. The other is the Anthropic PHP SDK itself, published as `anthropic-ai/sdk`. The runtime must be PHP 8.1.0 or newer, which is the SDK's minimum supported version.

```bash
composer require "anthropic-ai/sdk" "guzzlehttp/guzzle:^7"
```